To display only the participants whose video is actually on, a Windows app built on the Zoom Video SDK tests each user before subscribing. The Zoom plugin's singleton hierarchy guide (in the anthropics/knowledge-work-plugins repository) places this test in a loop over the user list delivered to `onUserVideoStatusChanged`. The status comes from the user's pipe, while the subscription goes through the user's canvas, and the deciding value is `isOn`.

```cpp
if (user->GetVideoPipe()->getVideoStatus().isOn) {
    user->GetVideoCanvas()->subscribeWithView(hwnd, ...);
}
```